To learn why deals are being lost to particular rivals, a sales team can give Claude an instruction like this one: "Pull the closed-lost deals in our CRM from the last 6 months where DataGuard, BackupPro, or SecureVault appear in the competitor field. Read the deal notes for each competitor and tell me what patterns you see for each one. Search the web for their websites, G2 reviews, and recent positioning to find additional information." The period and company names are examples. This request forms the research half of a prompt for a battlecard library, Claude's set of per-competitor sales reference cards.